`pause_turn` is one of three stop reasons, along with `tool_use` and `compaction`, that do not force the C# SDK's tool runner to exit. A stop reason is the value on a Claude API response that says why it ended. After any other value, this beta runner leaves the loop even if `SetParams()` or `PushMessages()` changed its state during that iteration. State changes therefore belong only on turns where the stop reason is `tool_use`.

```csharp
if (message.StopReason != "tool_use")
{
    continue; // leave state untouched
}
```